In a machine shop, a toolpath-review agent runs on a workstation beside the cutting software it needs. A shell script zips the agent's notes about each alloy after every run and unzips them before the next, and it sometimes misses a file.

The agent runs on Claude Managed Agents in a self-hosted sandbox, meaning the shop supplies the execution environment. On August 19, 2026, sessions in self-hosted sandboxes gained the ability to attach memory stores. The SDK worker handled the copying in both directions: it downloaded each attached store into the sandbox at that store's `mount_path`, and it synced the agent's changes back to the store.

To retire the script, the developer attaches a memory store to the session and has the agent keep its notes under the `mount_path`. The release covered the Python, TypeScript, and Go SDK workers, so the sandbox should run one of those three.